**Looking back at what an agent did in a session**

To inspect a finished Claude Managed Agents run, for instance to see which tools the agent called, loop over the session's recorded events in Python. Managed Agents is in beta, so the request carries a beta flag; in the May 3, 2026 Claude Cookbook guide on Outcomes that flag was `managed-agents-2026-04-01`. Given an `anthropic.Anthropic()` client and an existing `session`, the method that returns the log is `client.beta.sessions.events.list`:

```python
BETAS = ["managed-agents-2026-04-01"]

for ev in client.beta.sessions.events.list(session.id, limit=1000, betas=BETAS):
    if ev.type == "agent.tool_use":
        print(ev.name)
```